**Q: We run ads on Google, Bing and Yahoo! JAPAN. My understanding is that Windsor.ai for Search Ads lets Claude edit keywords and bids on all three. Right?**

Not quite. The plugin's listing names two platforms for changes such as adding and removing keywords and negative keywords, and setting budgets, bids and bidding strategies: Google Ads and Microsoft Ads (Bing Ads). Yahoo! JAPAN Ads is not named for those edits. It is covered on the reporting side, though, so the Windsor.ai for Search Ads plugin's reports span Google Ads, Microsoft Ads and Yahoo! JAPAN Ads. For keyword, budget and bid edits from Claude, the platforms to count on are Google Ads and Microsoft Ads.